**Q: Right after IT changed a policy, I reconnected to our Linux build server in Claude Desktop and Claude's reply stopped halfway. Did I lose the conversation?**

The conversation can be resumed. What you describe matches the switch to preinstalled programs for SSH remote sessions. The first time a device with `sshHostProgramsPreinstalled` turned on connects to a prepared host, meaning one where an administrator has installed the remote server and Claude Code, Claude Desktop ends the remote server that it had started from your home directory. The work running under that server ends with it, and a turn in progress is cut off.

Administrators should deliver this key when no work runs on the hosts, overnight runs included, and warn users beforehand.